The state Medicaid policy crawl in the fraud-detection skill of Anthropic's healthcare plugin has an output target of 51 `<state>.json` configs plus a filled `STATES.md` checklist. After that, per the skill's `CRAWL.md`, `fetch-reference.js` gets one `state-policy` handler. It reads `state-policy/*.json` and fetches each `docs[].url` to this path:

```
data-cache/reference/<q>/policy/<state>/<slug>.{pdf,txt}
```